**I lead a support team and review our inbox every week. Can the Chatway plugin for Claude show me patterns across conversations, not just handle single tickets?**

Pattern-finding is the job of chatway-support-insights, a skill in the WooCommerce Customer Support by Chatway plugin. It analyzes Chatway customer conversations and looks for three things: recurring issues, support trends and knowledge gaps. Your weekly routine matches one of the uses named in the plugin's Claude marketplace listing, which includes weekly support inbox reviews, live chat trend analysis and support quality audits. The analysis rests on conversations in Chatway, as the plugin works without direct access to live orders.